`before_id` is one of the optional query parameters accepted by List Workspace Members, a beta organization endpoint of the Claude API. The value is a string: the ID of an object used as a cursor, which marks a position in the list for pagination. Supplying it makes the endpoint return the page of results located immediately before that object.

```
GET /v1/organizations/workspaces/{workspace_id}/members?before_id=<object ID>
```